Halfway through linking a bucket, the operations engineer for a sports-scheduling app realizes he accepted the suggested location without asking his team, and he looks for a way to edit it.

He is in the Claude Console's **Connect storage** dialog for customer-owned storage, the Enterprise Frontier Safeguards (EFS, in beta) feature that keeps Sealed Safety Data in a bucket he owns. For Google Cloud, the dialog collects three values: the project's number, a new bucket name that is unlikely to be in use, and a **Google Cloud region**, where `us-east5` is preselected and another supported region can be chosen.

Everything depends on whether he has clicked **Continue**. After that click, the only way to change any of the three is to delete the storage destination, which is Anthropic's record of the bucket, and connect it again. Settling all three values with his team beforehand avoids the redo.